**Questions and answers: /memory-management, /update and a scheduled /my-voice refresh**

People who build a writing-style skill called /my-voice in Claude Cowork meet several features that save or refresh information. These answers separate them.

**What does the Productivity plugin cover?**
It handles task management and day planning, and it builds up memory of important work context. It syncs with your calendar, email and chat.

**Where does /memory-management come from?**
It ships with the Productivity plugin. It is a two-tier memory system that lets Claude keep what it learns about how you work. /my-voice, by contrast, is a skill you build yourself on top of it.

**What does /update do?**
This Productivity plugin command syncs your tasks and refreshes memory based on your current activity.

**How do I refresh the voice profile on a recurring basis?**
Use a scheduled task. Either ask Claude to schedule the refresh or open Scheduled in the sidebar. On each run, the task re-reads the last 90 days of sent mail and Slack and merges anything new into /my-voice.

**How often should it run?**
A monthly refresh is the suggested rhythm, because writing shifts as a role does. The timing is whatever the request states: an example prompt sets the task for every Sunday at 6pm.

**Will a refresh wipe the rules I wrote myself?**
No. The scheduled refresh merges new material without losing rules added by hand. The example prompt also says so outright, ending with "keep every rule I've added manually intact."